A property-management chatbot vendor has one automation job that onboards landlords and another that once registered the vendor's own storage. A developer wants to bolt client-bucket registration onto the onboarding job so that it inherits that job's credential.

The storage job is the better base. On Claude Platform, registering a customer's bucket for Enterprise Frontier Safeguards (EFS) uses the same Admin API calls as customer-owned storage, starting with `POST /v1/organizations/external_storage`. The request sets `user_profile_id` to the landlord's user profile ID. That field must be there at registration, because it can't be added later, and a bucket without it can receive other customers' data.

The credential differs from the one for onboarding calls. Authenticate with the credential for storage requests on Amazon S3 or Google Cloud Storage, whichever the landlord uses, and keep the onboarding credential out of this call.